**My Claude agent needs to show the user a code snippet mid-turn. Can a progress update carry it?**

*It's running on Claude Fable 5.1 with `display: "updates"`, and I'd love for the exact snippet to pop up before the next tool runs.*

Don't rely on the update for that. Progress updates, enabled for that setting by the `thinking-display-updates-2026-08-18` beta on the Claude API, are `thinking` blocks placed before tool calls. Their returned text is a summary of Claude's note, normally a sentence or two, so it isn't a channel for verbatim content.

When Claude has to display exact text during a turn, code being the typical case, give it a tool that sends the user a message.